Two panels on a bike-rental company's internal dashboard disagree. One charts daily Claude tokens, the other shows a single total for "the same" period, and both start at 14:20 UTC, when the new support bot launched.

The beta Usage and Cost Analytics API on Claude Platform (`/v1/organizations/analytics/usage` and `/cost`) rounds both ends of a range down. With `time_bucket_width` set, they move to a UTC bucket boundary, and with no bucket width they move to the hour. The daily chart uses `1d` buckets, so its start drops to 00:00 UTC. The total has no bucket width, so its start drops only to 14:00. The chart includes fourteen hours that the total leaves out.

To make the reads comparable, put `starting_at` and `ending_at` on a boundary that neither read moves. When one read uses `1d` buckets, that boundary is UTC midnight.